**A browser page saying sign-in has not finished**

Seeing a page that reports sign-in as unfinished during a terminal login to an MCP server means the request was ignored. The cause is one of three: the callback's `state` value came from a different OAuth flow, the callback was a repeat, or the request went to the wrong path. No success is claimed for any of them. The page is served by the callback listener of the MCP Inspector CLI and TUI, which responds to nothing except the flow currently under way.